**Does Claude Platform on AWS trim the multilingual coverage?**

*I remember hearing that anything Claude on AWS gives you foreign languages through the Messages API only. We're planning an Indonesian-language assistant on Claude Platform on AWS and wanted Managed Agents for it. Dead end?*

Your plan works. Claude Platform on AWS provides multilingual support through the Messages API and through Managed Agents, and both cover all Claude models. An Indonesian assistant can use either one, with the support always on.

What you heard fits different platforms. Amazon Bedrock and Amazon Bedrock (bedrock-runtime) list multilingual support under the Messages API alone. Check which of these offerings your team actually uses: if it is Claude Platform on AWS, both APIs are Available for multilingual work.